Enter, Escape and Tab each have a Ctrl combination that Claude Code always receives as that key. Enter arrives from Ctrl+M, Tab from Ctrl+I, and Escape from Ctrl+[, although in a terminal using the Kitty keyboard protocol the Escape case needs Claude Code v2.1.242 or later. Because these combinations reach Claude Code as those other keys, a custom keybinding can't give them a separate action. Ctrl+M, Ctrl+I and Ctrl+[ are therefore on Claude Code's list of reserved shortcuts.